With the last long-lived Claude API key deleted from a real-estate listing polisher, its maintainer proposes to stop reviewing the company's identity provider settings. His reasoning is that nothing is left to steal.

Workload Identity Federation, which exchanges a JWT from that provider for a short-lived Anthropic token, does limit the harm from a leak. It is not a complete security solution on its own. Federated authentication is only as strong as the upstream identity provider that signs the JWT, so the provider's settings still need attention.

For defense in depth, he should pair federation with the controls that the identity provider already supports: workload identity binding, conditional access, and audit logging. Those reviews stay on the schedule alongside the federation setup in the Claude Console.